Response relevance assesses how well a reply from a Claude customer support chatbot addresses the specific question or issue that the customer raised. The method is to collect a set of conversations and give each response a relevance rating. LLM-based grading, in which a large language model assigns the ratings, lets this evaluation run at scale. The recommended target is a relevance score of 90 percent or above.